**I audited an Agent Skill last month and it was clean. It pulls reference data from a URL at run time. Still safe?**

The audit can't guarantee that. Agent Skills, the packages of instructions and code that extend Claude, carry particular risk when they fetch from external URLs, because whatever comes back might contain malicious instructions. Your review covered the bundled files as they stood last month. The remote content sits outside that bundle and can change later, so a Skill that was trustworthy can become compromised through its external dependencies. Whether the fetch can happen depends on where the Skill runs: Skills on the Claude API have no network access, Skills in Claude Code have full access, and on claude.ai it varies with user and admin settings.